**What does `organization_binding_mismatch` mean on a Claude Fable 5.2 request? The history is byte-for-byte unchanged.**

It means the thinking block came from a different account, so your history isn't the problem. Thinking blocks produced by Claude Fable 5.2 or Claude Mythos 5.2 are usable only in the account that created them or in an account linked to it. When some other account replays one, the block isn't used, and that reason code is what gets reported. You'll find it on the Claude API and, where these models are offered there, on Google Cloud Vertex AI. Look at which account generated the original turns and which one is sending the request now; the reasoning carries over only when they're the same or linked.